**How do I stop people in my org from kicking off tasks in Claude Desktop that then run in their Chrome browser?**

One way is to turn the Claude in Chrome extension off for the whole Team or Enterprise organization. Sign in to Claude with your Owner account, go to **Organization settings > Claude in Chrome** (claude.ai/admin-settings/browser-extension), and toggle the extension off. Keep in mind that this switches the extension off entirely for your members, so it affects more than the desktop handoff. The browser built into Claude Desktop for Cowork doesn't require the extension and is managed separately, from **Organization settings > Capabilities**. An alternative to the toggle is disabling `isLocalDevMcpEnabled` in your Enterprise configuration.